**Breakpoints 1 to 4: names and positions in Claude's four-breakpoint caching pattern**

Breakpoint 1 in the four-breakpoint prompt caching pattern of the Claude Messages API is the tools cache, set by `cache_control` on the last tool definition. Breakpoint 2, the reusable instructions cache, sits on the static system instructions. Breakpoint 3, the RAG (retrieval-augmented generation) context cache, sits on the knowledge base documents. Breakpoint 4, the conversation history cache, sits on the final user message. Together they use all four available breakpoints.

```json
{
  "model": "claude-opus-5-6",
  "max_tokens": 1024,
  "tools": [
    {
      "name": "get_document",
      "description": "Retrieve a specific document by ID",
      "input_schema": {
        "type": "object",
        "properties": { "doc_id": { "type": "string" } },
        "required": ["doc_id"]
      },
      "cache_control": { "type": "ephemeral" }
    }
  ],
  "system": [
    { "type": "text", "text": "Static instructions...", "cache_control": { "type": "ephemeral" } },
    { "type": "text", "text": "Knowledge base documents...", "cache_control": { "type": "ephemeral" } }
  ],
  "messages": [
    {
      "role": "user",
      "content": [
        { "type": "text", "text": "Summarize document 3.", "cache_control": { "type": "ephemeral" } }
      ]
    }
  ]
}
```